A marketing director receives a short memo on a proposed tagline from the legal team. He asks why it opens with a warning paragraph and whether future memos could drop it to save space.

The memo came from the `clearance` skill in the `ip-legal` plugin of Anthropic's anthropics/claude-for-legal repository, and the warning is required. The skill tells Claude to place a disclaimer at the top of every output, with the instruction "Do not drop it. Do not soften it." The disclaimer begins "This is a first pass, not a clearance opinion." It ends by saying that a registered trademark attorney evaluates before anyone adopts, files, or invests in the mark. For the director, that means the tagline should go to trademark counsel before the campaign spends money on it, whatever the memo's flags show.